Since starting a desk job, Hana suspects she barely moves anymore. Her watch records everything, but she never opens its reports.

She can simply ask Claude for Android, which reads data from Health Connect, Android's centralized health and fitness platform. The steps are short:

1. She asks a health or fitness question, such as "How active have I been this week?" or "Show me my sleep trends."
2. Claude requests Health Connect access if she hasn't already granted it.
3. She reviews the permission prompt and selects which data types to share.
4. Claude analyzes the data and provides insights, often with charts.

The feature is in beta on Pro, Max, and Ultra plans only, requires Android 14 or later, and is limited to US users. Claude is not a medical device and cannot provide medical guidance, so Hana should always consult a licensed professional.